Should cut-off answers be deleted or marked wrong? A developer testing a Claude-powered tool that writes minutes for homeowners' association meetings finds that a few long meetings produced minutes with the final agenda items missing.

Neither choice matches the `/claude-api build-eval` layout. A response that hit `max_tokens`, the cap on its output length, keeps its row in `results.jsonl`. Every row carries `stop_reason` and a `status`. The status is `ok` normally, and the runner sets it to `truncated` when the response hit that cap.

The report counts truncated rows and leaves them out of the means. The developer can see how many sets of minutes were clipped, while the average score isn't pulled down by treating an unfinished answer as a wrong one. These rows are separate from `errors.jsonl`, which holds attempts that failed before producing a scorable output.